A separation between systems that write data and systems that read it, left by a rebuild on Amazon Web Services, gave a South African bank the foundation for its AI guardrails. In-house engineers built those guardrails, and the work came before anything was built with AI. Andrew Baker, Group CIO of that bank, Capitec, called the focus "asset protection," in contrast to "asset creation."